**What a `pause_turn` handler must cover**

A `pause_turn` handler is expected in any Claude Messages API agent loop that uses server tools such as web search. The stop reason appears when the server-side sampling loop reaches its iteration limit, 10 per request by default. A robust handler allows for repeated pauses, since a continuation can pause too, and it passes back the container ID whenever the response includes a `container`, which keeps the turn's files. With the Resumable Messages beta enabled, the handler continues by resumption token.